**Postmortem: crop boxes drifted whenever requests fell back to a second model**

*Setup.* A catalog tool sends 1400x1400 product photos to the Claude API and crops around the points Claude returns. It normally calls a Claude 4.7 or later model and sometimes falls back to an earlier one.

*Symptom.* A share of crops landed up and to the left of the product. No request had failed.

*Cause.* The converter always assumed high-resolution limits, 2576 px and 4784 visual tokens, which apply to Claude 4.7 and later. The fallback model is on the standard tier that all other models use, with 1568 px and 1568 visual tokens. At `ceil(1400 / 28) * ceil(1400 / 28)` = 2500 tokens, the photo passes untouched on the first tier and shrinks to 1092x1092 on the second. A returned point of (546, 780) meant (700, 1000) on the original but was used unscaled. Applying the wrong tier's limits shifts every coordinate and raises no error.

*Fix.* The resized dimensions now come from the limits of the model that was actually called. The Python converter clamps first, then scales:

```python
def to_original(x, y, original_width, original_height, resized_width, resized_height):
    x = min(max(x, 0), resized_width)
    y = min(max(y, 0), resized_height)
    return (x * original_width / resized_width,
            y * original_height / resized_height)
```

*An option considered.* A pipeline that expects no server-side resizing can make it fail loudly by setting a field on the image block:

```python
image_block["transformations"] = {"oversized_image": "error"}
```

With it, any image that would have been downscaled gets a 400 error naming the size that fits. Here it would have exposed the first fallback request.